**How to Check for Duplicate Tickets and Act on a Match**

In the customer-support plugin from Anthropic's knowledge-work-plugins repository, the ticket-triage skill has Claude look for duplicates before it creates a new ticket or routes one. A duplicate is a report of an issue that is already being tracked.

**Run four checks.**

1. Search by symptom, looking for tickets with similar error messages or descriptions.
2. Search by customer, to see whether this customer already has an open ticket for the same issue.
3. Search by product area, looking for recent tickets in the same feature area.
4. Compare the report against documented known issues.

**If a duplicate turns up, take four actions.**

1. Link the new ticket to the existing one.
2. Tell the customer that this is a known issue being tracked.
3. Add any new information from the report to the existing ticket.
4. Bump the priority if the new report adds urgency, for example because more customers are affected.

**Review the escalation triggers.** The fourth action overlaps with a broader rule. The skill ranks tickets from P1 (Critical) down to P4 (Low) and tells Claude to raise the priority automatically in five situations. One is a detected pattern, in which multiple customers report the same issue. Another is growth in scope, meaning more users, more data or new symptoms. The remaining three are a customer waiting longer than the SLA (the expected response time) allows, a customer explicitly escalating or mentioning executive involvement, and an existing workaround that stops working.